A regulatory digest that carries too much noise stops being read. Anthropic's regulatory-legal plugin (claude-for-legal repository on GitHub) guards against that with a materiality threshold, which sorts each incoming development into one of three outcomes: shown right away, held for the weekly digest, or left out. The `reg-change-monitor` agent and `/regulatory-legal:reg-feed-watcher` both depend on this setting. The user establishes it during a 3-4 minute stretch of first-run setup, which the plugin calls "the key question": Part 2 of `/regulatory-legal:cold-start-interview`.